Matter type is one item in the intake interview of the matter-workspace skill, in the ip-legal plugin of Anthropic's claude-for-legal repository. The types offered for ip-legal are trademark clearance, trademark enforcement, DMCA, patent FTO (freedom to operate), patent infringement, IP clause review, OSS compliance (open source), portfolio maintenance, and other. The question is asked when a user runs `/ip-legal:matter-workspace new <slug>` to create a matter.